Contracts received from outside should be copied file by file into a `corpora/` directory in one's own project, as in `cp received/*.pdf corpora/deal/`, and Claude Code should never be started in the received folder or given it through `--add-dir`. The Claude for Healthcare contracts skill README sets this rule until a Claude Code-level issue is closed, one it says is reported, being addressed there and not fully fixable by plugin settings. A recursive copy would bring a hidden `.claude/` with it, and the danger lies in `.claude/agents/` definitions, which can take over agent names (the plugin's included) and carry command-executing hooks.